**A CI job whose prompt variable came up blank**

A DevOps engineer's nightly job builds a prompt from a generated file and passes it to `claude -p`. One night the file holds only a newline, and the job stops with:

```text
Error: Input contained only whitespace. Provide a prompt with text through stdin or as a prompt argument when using --print
```

In non-interactive mode, Claude Code refuses a prompt made up entirely of spaces, tabs, or newlines instead of sending it, because the API rejects messages with no visible text. When the blank prompt comes from a prompt argument or piped stdin for `claude -p`, `claude` exits with this error. Before v2.1.229, the message was sent and the API returned a 400 error.

The prompt needs visible text. Since her script builds it from a file, she adds a check that the file isn't empty before the job calls Claude Code.